**A 200 response does not prove that a destination works**

A script that treats HTTP 200 as proof of a working telemetry destination will report failed tests as passes. The Claude API answers 200 when the destination returned a 2xx status and also when it did not. The field to inspect is `result.type` in the body: its value is `success` or `failure`. This applies to Test a Telemetry Destination (`POST /v1/organizations/telemetry_destinations/{destination_id}/test`), one of the beta organization endpoints.